**"Validate at each checkpoint"**

"Validate at each checkpoint" is a step in the test-driven workflow that Anthropic's agentic coding guide recommends for Claude Code. After each implementation step, the user runs the tests and reviews the code changes. Claude Code can help analyze the test results and identify issues, but the guide adds a condition: the user should not let it move forward until the current functionality is solid.